Two events on a self-hosted Claude Managed Agents server can reach your inbox: a daily check of agent sessions finding high-risk ones, and a daily check pausing an agent. Receiving those messages depends on a mail server being connected, and a single setup is enough. That email configuration is what allows risk detection to send its alerts.